**Memory expiration policy in brief**

Memory expiration is a maintenance task that comes with Claude's memory tool, the feature that lets Claude keep files under `/memories` across conversations. The rule is based on access: files that have gone a long time without being accessed should be deleted, and the cleanup should recur periodically. Responsibility falls on the application, since the tool operates client-side and the files live in storage that the developer controls.